**Minutes: security review of customer issuer registration (Claude Managed Agents, beta)**

*Topic.* How our authorization server comes to trust a customer before it accepts workload authorization grants, the short-lived JWTs that Anthropic sends on behalf of agents in Claude Managed Agents. The feature is in beta and available by request.

*Item 1: terminology.* Attendees had been saying "issuer" for two things. Agreed wording: the *customer issuer* is the Anthropic URL identifying the organization that runs the agents, and *our issuer* is the URL identifying our authorization server. A grant's `iss` must match a stored customer issuer exactly. Its `aud` must be exactly our issuer, as a string or as an array with no other item.

*Item 2: intake channel.* A proposal to accept issuer URLs through an anonymous web form was rejected. The URL has to come from the customer over a channel in which we can confirm who they are, and it must begin with `https://identity.anthropic.com/issuers/`.

*Item 3: procedure.* Registration happens once per customer:

1. Tell the customer which scopes to request, and assign each account an `aud_tenant` identifier if customers can hold several accounts.
2. Obtain and check the issuer URL as in item 2.
3. Save the full URL against the customer's account or accounts.
4. Give the customer a means of deciding what their agents may do.

*Item 4: the `tenant` claim.* One reviewer asked whether comparing `tenant` adds anything, since Claude Managed Agents gives every customer a unique issuer URL. It is a suggested extra rather than a replacement for the `iss` match. Some other issuers serve many customers and tell them apart by `tenant`, so the group chose to require that it match the customer too.